**Could someone paste an end-to-end Rust snippet that sends an untyped option to Claude and reads an untyped field back? Any extra dependencies?**

One extra dependency is needed: the `serde_json` crate, which you add with `cargo add serde_json`. With the Anthropic Rust SDK (in beta), the whole pattern takes four lines, starting from `params` that you already built:

```rust
let params = params.extra_field("new_parameter", true);
let message = client.messages().create(params).await?;
let fields = serde_json::to_value(&message)?;
println!("{}", fields["new_field"]);
```

The first line attaches a parameter that the SDK has no type for, and the second makes an ordinary Messages call. The third turns the typed message into JSON so that you can look up any field by name. If Claude's response has no field called `new_field`, the lookup gives null.